Tomasz runs technology for an architecture firm on Claude Enterprise. A project manager has asked him to let the design coordinators use some of Asana's actions through Claude but not others, and he is trying to find the screen where that gets decided.

The place is Organization settings > Roles. Enterprise admins use it to decide, for every custom role, which connectors are available and which tools on each connector members can use. A connector here is the link between Claude and an app like Asana, and its tools are the individual actions it offers. A custom role has a Connectors tab, where a connector's tools can be set to allowed or blocked. Tomasz opens the design coordinators' custom role, goes to its Connectors tab, and marks each Asana tool as allowed or blocked according to what he is comfortable with.